A newly promoted internal audit manager has four areas of the business to test this quarter and does not want to draft every checklist from a blank page. She wonders whether Claude can start her off with standard steps.

The `sox-testing` skill, part of the finance plugin in Anthropic's knowledge-work-plugins GitHub repository, covers this in step 5 of its workflow. It tells Claude to provide pre-built test step templates based on the control area being tested. The skill supplies templates for four areas: Revenue Recognition, Procure to Pay, Financial Close and ITGC (IT general controls). Each has five steps. She picks the area through the first argument of the skill's usage line:

```
/sox <control-area> <period>
```

The skill assists with SOX compliance workflows but gives no audit or legal advice, so qualified financial professionals should review the workpapers before use in audit documentation.